Server code has no screen to photograph, and Diego, a backend developer, wonders what evidence an autonomous agent could be made to inspect before it records an API test as passed.

Anthropic's archived repository riv2025-long-horizon-coding-agent-demo uses a result file in place of an image. For a backend test, its onboarding guide says, the agent runs `backend-verify.cjs`, which writes `screenshots/test-id-result.txt` and `screenshots/test-id-console.txt`. The result file must contain both of these markers:

```
VERIFIED_BY: backend-verify.cjs
RESULT: PASS
```

The agent must `Read` both files before it can mark the test as passing in `tests.json`, the file that tracks test outcomes. The rule is enforced by `_validate_test_result_modification()` in `src/security.py`, the same function that requires a Playwright screenshot and console log for frontend tests.